Answering account questions, finding the right records, and helping to move work forward "without jumping between tabs" are the three outcomes that one Claude marketplace listing promises from an assistant connected to customer relationship management (CRM) data. The listing belongs to item. By its own description, item supports these outcomes by bringing in live context drawn from contacts, companies, deals, lists, saved views, notes, and relationship history.